More of the same, a restatement or a mere notation swap gets a math extension for above-level students rejected. To pass, it must demand thinking that at-level students aren't already doing. Students might write a problem, design a counterexample or build an argument from scratch; preview a real higher-grade concept rather than just its notation or vocabulary; find a generalization, equivalence or inverse relationship; or shift from applying to analyzing, evaluating or creating (a Bloom/DOK shift). Rule R7 in the math reference of Anthropic's `k12-lesson-differentiation` skill calls this the above-level extension quality test.